Hana is building a review tool for a bike-rental company's support desk. It should display what agents wrote about each customer interaction in Zoom Contact Center and let someone correct a typo in that text. Following the pattern of other permission names, she typed the editing one with `:admin` on the end and can't find it in the list.

The name she needs is shorter. In the Zoom plugin's classic OAuth scopes reference in anthropics/knowledge-work-plugins, the scope (a named permission covering certain APIs) for editing notes is `contact_center_note:write`, with no `:admin` suffix. It is described as "Manage all contact center note information" and has one associated API, Update a note. The reading side does carry the suffix: `contact_center_note:read:admin` covers List notes, Get a note and List engagement notes. Hana's tool requests both:

```
contact_center_note:read:admin
contact_center_note:write
```